**I read that a `ui.render` "refused:" line means my mod's tree is too big, but mine is tiny and the line ends with "; the engine drew its own". What gives?**

Check your Claude Code version. The size-limit meaning of `refused:` applies from v2.1.307. Before that release, a `refused:` line for any render site reported any tree that failed validation, oversized or not. For the `Pane` and `AbovePrompt` sites, the line on those versions ended with `; the engine drew its own`, which matches what you're seeing if your mod draws at one of them.

On a release older than v2.1.307, don't assume size is the issue. Read the reason given after `refused:` and fix what it names.